**Q: A teammate told me to always fill in every iOS init option for the Zoom Meeting SDK in React Native, just to be safe. So I should set the bundle path, app group and ReplayKit fields no matter what?**

That advice conflicts with the React Native Meeting SDK troubleshooting guide in the Zoom plugin, found in Anthropic's knowledge-work-plugins repository. Under iOS-specific initialization issues, the guide names three fields, `bundleResPath`, `appGroupId` and `replaykitBundleIdentifier`, and describes them as optional. It attaches two conditions to them: they should be used only when needed, and they must be correctly configured. If initialization misbehaves on iOS, go through those three fields one at a time. Ask whether your app needs the field at all, and if it does, confirm that it is configured correctly.